The `records` metric and team totals in Common Room analytics can both count the same record more than once, according to the Common Room plugin's manager-report skill. Team totals add per-rep values, so a contact that two reps worked counts twice. `records`, the distinct-record count, counts a record once per rep per period. As a result, the weekly rows of a trend can sum to more than the total for the whole window.